A 400 error greets the developer of a podcast show-notes tool the moment she opens her stream. She had wanted early notice of everything her Claude Managed Agents session does, so she listed every event type she knew, `session.status_running` included, in the preview request.

Event deltas (beta, header `managed-agents-2026-04-01`) accept only two values in the `event_deltas[]` query parameter: `agent.message` and `agent.thinking`. Any other value returns a 400 error, and so does a request with more than 100 values.

The parameter is repeated once for each event type to preview. With the brackets percent-encoded, the corrected request is:

```text
GET /v1/sessions/{session_id}/events/stream?event_deltas%5B%5D=agent.message&event_deltas%5B%5D=agent.thinking
```

Previews are opt-in for each stream connection, so every connection that should show live text needs the parameter.